Each building site at a construction firm has a Slack channel, and subcontractors come and go as Slack guests. The firm's developer is building a per-site form that asks, "What should Claude do while a subcontractor is here?"

The form maps to `guest_policy` in the Claude Tag API, which is in beta for Claude Enterprise organizations only. It takes one of three objects:

| Value | Label in claude.ai | Claude's behavior |
| --- | --- | --- |
| `{"type": "allow"}` | **Full access** | It answers. |
| `{"type": "restrict"}` | **Restrict** | It doesn't answer. |
| `{"type": "channel_only"}` | **Channel only** | It answers using only the Bundles attached to that channel itself. |

The third choice needs an error path. An organization might not have `channel_only` available, and in that case a request setting it returns `400`.